Three situations become denials once an organization moves Anthropic's Prior Authorization Review Skill off its default policy: a provider who is not verified, any invalid code, and required criteria rated NOT_MET. Among the criteria ratings, PENDING is kept only for INSUFFICIENT. The lines that express this are:

```
If provider not verified → DENY
If any codes invalid → DENY
If required criteria NOT_MET → DENY (only use PENDING for INSUFFICIENT)
```

They are the Strict Mode rules given in `references/rubric.md` of the prior-auth skill in the anthropics/healthcare repository on GitHub.